**Limits on file creation after using Personal Finance in Claude**

Personal Finance in Claude can restrict what Claude does for the chat in which it is used. After Claude uses your linked accounts in a chat, it may not be able to run code, make Word, Excel, PowerPoint or PDF files, or publish an artifact. Plain text files such as .csv, .md and .html are still possible, and Claude can still present text and tables in the conversation.